A container-tracking company is retiring the assistant that used to draft delay notices. Its shutdown tool is supposed to print the moment of retirement, but the line comes out wrapped as `Optional[...]` instead of showing a plain time.

The assistant is an agent in Claude Managed Agents, the stored object that holds a model, a system prompt and tools. In the Java SDK, where these calls live under the `client.beta()` namespace, archiving needs a single call that takes the agent ID. The returned object carries the archive time in `archivedAt()`, and that accessor hands back an optional value. The wrapper has to be opened before the time is printed:

```java
var archived = client.beta().agents().archive(agent.id());
System.out.println("Archived at: " + archived.archivedAt().orElseThrow());
```

The developer's version had left off `.orElseThrow()`, which extracts the timestamp from the optional.